Marta builds a mobile checkout flow with Claude Code in her terminal. Halfway through a long turn she notices that Claude is refactoring the wrong module, so she types two corrections. Both sit in the queue while the turn carries on, and she wants Claude to read them immediately.

Claude Code 2.1.275, released September 17, 2026, added a send-now key for this moment. Pressing ctrl+enter, or the sequence ctrl+x ctrl+s, interrupts the turn in progress and sends every queued message at once, so both of Marta's corrections go out together.

The display also helps her tell what has arrived. Sent and queued messages appear in gray until the model receives them. To confirm that her installation is recent enough, she can run:

```
claude --version
```